**Changing effort for one Claude Code session**

Sometimes a single session needs an effort level different from what the `effortLevel` and `modelSettings` settings specify. Claude Code allows an override that applies to the main conversation's model, lasts for that session, and isn't persisted. The CLI flag is `--effort`, as in `claude --effort high`. It accepts `low`, `medium`, `high`, `xhigh`, `max`, or `ultracode`, though which of these can be used varies with the model.